The code execution tool, which lets Claude run Bash commands and handle files in a server-side sandbox container, is not eligible for zero data retention. Its container data is retained for up to 30 days. The tool is also not HIPAA eligible. Both statuses apply to Claude API requests sent to `/v1/messages` with the `code_execution` tool.